# Pull request feedback: a Python cleanup script for retired plugins

The submitted script tidies a Claude Enterprise organization through the Plugins API. Here `session` is a `requests.Session` carrying the `x-api-key` and `anthropic-version` headers, and `BASE` is the API host.

```python
def remove(url):
    for attempt in range(4):
        r = session.delete(url)
        if r.status_code not in (500, 503):
            r.raise_for_status()
            return
        time.sleep(2 ** attempt)

plugin = f"{BASE}/v1/organizations/plugins/{plugin_id}"
with ThreadPoolExecutor(8) as pool:
    list(pool.map(remove, [f"{plugin}/installation_settings/{t}" for t in targets]))
```

**Keep the bounded backoff.** A `503` is usually temporary, and retrying with backoff up to a limit you choose is right for repeatable requests. Do not reuse this loop for uploads, which may have been stored despite a `500`, a `503`, or a lost response. Also raise an error when the attempts run out.

**Accept `404` on a repeat.** Suppose the first `DELETE` took effect but reported `500`. The second attempt finds nothing and returns `404`, and `raise_for_status()` fails a job that succeeded. For plugin deletions and installation-setting removals, count a `404` on the repeat as success, provided the IDs in the URL are correct.

**Drop the thread pool.** All eight workers write installation settings for one plugin. Simultaneous writes to the same plugin can be answered with `503` and `x-should-retry: true`. Those can be resent after a second or two, but the writes should go one at a time.

**Report credential errors separately.** A `401` means `x-api-key` was absent or unrecognized, and a `403` can mean the key lacks the required scope (`DELETE` endpoints accept `write:plugins`).

**On extending this to members' plugins.** Deleting one is permitted. The ownership `403` covers uploading to, changing the served version of, or setting the default for a member's plugin or personal marketplace.